**Q: Does the Rill plugin handle security policies on metrics, or just dimensions and measures?**

It handles all three. In the Rill plugin from the Claude marketplace, the `rill-metrics-view` skill covers metrics views, which the listing describes as semantic-layer resources in the Rill business intelligence platform. The skill's stated scope includes dimensions, measures and security policies. Metrics views are one of six Rill resource types that the plugin teaches an agent about. To put the skill to work, the listing suggests a prompt such as "Create a metrics view for my orders table with revenue and customer count measures", in which revenue and customer count are the measures being defined.